The Claude Opus 5.6 migration guide is Anthropic's documentation for switching to Claude Opus 5.6 from previous Claude versions. It belongs to the set of migration guides in the Claude Platform documentation and names only that one model. That makes it different from the guide for Claude Fable 5.2 and Claude Mythos 5.2, which covers two models together. A reader who also wants performance comparisons between models can review the Models overview, and detailed API specifications are in the API overview.